A developer prototyping a sheet-music arranging tool wants agent notifications to reach a desktop computer in the office. She creates a hostname whose DNS record holds the machine's local network address. The URL opens fine from her chair, but nothing from Anthropic ever arrives.

For Claude Managed Agents webhooks, the endpoint URL must use HTTPS on port 443 with a publicly resolvable hostname, and it has to resolve to a public IP at the moment Anthropic connects. When it resolves to a non-public IP, the endpoint is disabled at once, without waiting for failures to accumulate. Its `disabled_reason` then reads:

```
auto-disabled: endpoint URL resolved to an invalid address
```

She needs to host the handler behind a hostname that resolves to a public address and then reverse the disable in the Console. Whatever was emitted during the disabled period is not replayed.